CLAUDE.md import paths in Claude Code on Windows must be written with forward slashes. An import is an `@` reference that loads another file into context alongside the CLAUDE.md. A correct Windows import looks like this:

```text
@C:/Users/me/docs/api-conventions.md
```

Separating the folders with backslashes means the file isn't loaded.